A product analyst feeds feature proposals into a system where one LLM splits the review into parts and others write each part. The individual write-ups read well, yet two of them cover nearly the same ground and an obvious angle is missing.

The trouble lies in the split. In the orchestrator-workers pattern, the orchestrator LLM analyzes the task and generates the subtask descriptions that the worker LLMs then execute. The Claude Cookbook's Python recipe of December 19, 2024 lists this as a failure mode: the orchestrator might not break the task down optimally, and for that reason prompt engineering is critical. The analyst should work on the orchestrator prompt, modifying it to guide decomposition for her domain. The recipe also suggests experimenting with orchestrator strategies, for example asking for more or fewer subtasks.